A game studio's developer configures Claude in Slack from code, while the organization owner prefers the web interface. Their conversations stall because he says `reply_mode` and she can't find that word on her screen.

They are changing the same settings. The Claude Tag API (beta, Claude Enterprise organizations only) exposes what an organization owner edits at **Organization settings > Claude Tag** in claude.ai. A channel's page there uses these labels:

| API setting | Label in claude.ai |
| --- | --- |
| `enabled` | Enable Claude Tag in this channel |
| `instructions` | Channel instructions |
| `model` | Model |
| `environment_id` | Environment |
| `guest_policy` | How should Claude work in channels with guests |
| `reply_mode` | How Claude participates |

When the developer mentions `reply_mode`, the owner should look for **How Claude participates** on the channel's page.